A customized `/brief` skill, tailored from the Legal plugin in Claude Cowork, should be tested once it is saved. The test has three parts: run the skill on a question whose answer the user already knows, check the citations that come back with the brief, and tell Claude to fix whatever it got wrong.